A fourth-grade teacher has one science period tomorrow and wants to know how to divide it so that students investigate, talk, write and still finish with a check on learning. The `k12-lesson-plan-creation` skill, in Anthropic's k12-teacher-skills repository and included with Claude for Teachers, gives a fixed sequence for grades 3–5 in its science reference file. The six phases run in this order:

1. Launch Phenomenon, 5–10 min
2. Investigation, 15–20 min
3. Sensemaking Discussion, 10–15 min
4. Claim-Evidence-Reasoning Writing, 10 min
5. Model Update, 5 min
6. Exit Ticket, 3–5 min

Grade band is the primary structural branch in the skill's science guidance, and grades 3–5 is the band where written Claim-Evidence-Reasoning begins and student models become mechanistic. The guidance also says overall and per-phase timing must be realistic and the lesson must not be overloaded.